**Q: The Compliance API has both "auto_recharge" and "auto_reload" activity types. Aren't those the same thing named twice?**

They are two distinct groups. Auto-recharge applies to an API prepaid organization: `prepaid_auto_recharge_updated` records changed settings and `prepaid_auto_recharge_disabled` records it being switched off. Auto-reload applies to prepaid usage credit and has three types: `prepaid_extra_usage_auto_reload_enabled`, `prepaid_extra_usage_auto_reload_disabled` and `prepaid_extra_usage_auto_reload_settings_updated`.

When you query `GET /v1/compliance/activities`, put values from both groups in `activity_types[]` if you want every change across the two, since filtering on one group leaves out the other.